Priya administers Claude for a design agency. She set **How should Claude work in channels with guests** to **Channel only** so that Claude Tag, Claude's Slack presence, would answer in a Slack Connect channel (a channel shared with another company). A teammate mentions `@Claude` there and gets nothing, not even a notice.

That silence is expected from Claude Tag under any of three settings, so Priya checks each one:

- The **Enable Claude Tag** switch that covers the channel is off.
- The scope's **Claude Tag version** is **Legacy (disabled)**. To move the channel off Legacy, she opens its page under **Claude's access > Channels** and sets **Claude Tag version** to **New** on the **Advanced** tab.
- The channel's name matches one of the **Blocked channel patterns**. This block has an exception in some Enterprise Grid setups.

In all three cases Claude posts no explanation in the channel.